Which call should Python code make when it already has a Pydantic model and wants Claude to fill it from text? In the snippet below, the class is supplied as the `output_format` argument, and the result is taken from the response's `parsed_output` attribute.

```python
import anthropic
from pydantic import BaseModel

class Invoice(BaseModel):
    total_amount: float

client = anthropic.Anthropic()
response = client.messages.parse(
    model="claude-opus-5-6",
    max_tokens=4096,
    output_format=Invoice,
    messages=[{"role": "user", "content": "Extract invoice data from: Total: $500.00"}],
)
print(response.parsed_output)
```

The feature at work is structured outputs on the Claude API, and the Anthropic Python SDK method that uses it here is `client.messages.parse()`.